**A colleague sent me the screenshot they attached to a claude.ai chat, and it differs from the image the Compliance API gave me. Which one is wrong?**

Neither has to be wrong. The file content endpoint in the Compliance API, which Claude Enterprise organizations use to retrieve chat files, streams whatever claude.ai stored for the file. For images, the stored content can be a processed copy instead of the bytes the user uploaded, so a binary comparison with your colleague's local file can fail even when the download worked.

To confirm the transfer itself, compare against the values that describe the stored content. The file's `size_bytes` and `md5` fields refer to the stored copy rather than the upload, and the `Content-MD5` response header carries the base64-encoded MD5 digest of the bytes served to you.